Anthropic's example titled "Streaming thinking summaries" covers a two-stage display for applications on the Claude API: a summary of Claude's thinking is shown as it arrives, and the answer is shown after it. Thinking is the work Claude does before answering. The streamed text is not the raw thinking, because a different model writes it from the full thinking and keeps the key ideas. No `display` value returns the raw version. Billing covers the full thinking whichever `display` value is set. Thinking is a stable feature on supported models such as `claude-opus-5-6` and `claude-sonnet-5-6`.